**Troubleshooting: a 400 caused by the `thinking:` argument (Anthropic PHP SDK)**

*Symptom.* A call to `$client->messages->create()` returns a 400 after you change the model, and the request sets `thinking:`, the argument that configures Claude's extended thinking.

*Cause 1: a fixed budget on a model that dropped it.* Look for a fragment like this one:

```php
thinking: ['type' => 'enabled', 'budgetTokens' => 4096],
```

The budget form has been removed on Fable and Mythos 5/5.1/5.2, Opus 4.7+ and Sonnet 5+, and those models reject it with a 400. On Opus 4.6 and Sonnet 4.6 it is deprecated. Replace it with `['type' => 'adaptive']` on all of these models.

*Cause 2: disabling thinking where it is always on.* Claude Opus 5.6, Claude Sonnet 5.6 and Claude Opus 5.5 refuse `['type' => 'disabled']` at every effort level, so lowering effort does not clear the error. Remove `thinking:` or send `['type' => 'adaptive']`, which means the same thing.

*Cause 3: disabling thinking at high effort on Claude Opus 5.* This model allows `['type' => 'disabled']` up to and including effort `high`. Combined with `xhigh` or `max`, it fails with a 400. Either reduce the effort or stop disabling thinking.

*If you were using a budget to control depth.* On Claude Opus 5.6, Claude Sonnet 5.6 and Claude Opus 5.5, the control is the effort setting in the `outputConfig:` argument. Its default on those three models is `medium`, while Claude Opus 5 starts from `high`.